Three seconds is how long Claude Code waits by default for a gateway to answer `GET /v1/models?limit=1000`, the startup request that collects models for the `/model` picker. When the reply arrives later than that, discovery fails and nothing announces the failure, so a slow gateway is worth checking when expected models are missing. On Claude Code v2.1.269 or later, a developer can extend the wait by setting `CLAUDE_CODE_GATEWAY_MODEL_DISCOVERY_TIMEOUT_MS`.